A security architect at a state agency that has never used Claude is doing early homework. She wants to read Anthropic's guidance on setting the platform up securely, and her director wants to know where to ask for access.

These are two different places. Anthropic's FedRAMP Secure Configuration Guide for Claude for Government is available through Anthropic's trust center, so the architect finds it there. New agencies can request access to Claude for Government at claude.com/solutions/government, which is the director's route. The platform delivers Claude's coding and agentic work capabilities through a FedRAMP High authorized environment, and Anthropic announced it as generally available to federal and state agencies on September 30, 2026.